Amara, an operations lead at a clinic supplier, tidied her folders and renamed `invoices` to `invoice-matching`. That folder holds the instructions her AI agent uses for reconciling bills, and the file inside still carries the old label. She wonders whether the mismatch matters.

It does. The folder is a skill in the Agent Skills format, and the required `name` field in its `SKILL.md` frontmatter must match the parent directory name. She updates it:

```yaml
name: invoice-matching
```

While editing, she checks the other rules for `name`. It must be 1-64 characters long. It may contain only lowercase alphanumeric characters (`a-z`, `0-9`) and hyphens. A hyphen cannot be the first or last character, and two hyphens in a row (`--`) are not allowed. Her new value satisfies all of these.